The list view of the ai-inventory skill, from Anthropic's ai-governance-legal plugin (claude-for-legal repository), renders the EU AI Act inventory as a compact table with eight columns: ID, Name, Owner, Status, EU nexus, Role, Tier and Next review. Under the table come counts by tier and the line "N systems flagged for review within 30 days." Whenever it lists, the skill also makes this offer: "Want the full dashboard? Filter by status / tier / EU nexus / owner. Say the word."